Optional is the right assignment type when an MCP server's scope is attached to the deployment's client in Keycloak for self-hosted Claude Managed Agents. Before attaching it, the administrator gives it the exact scope name, enables **Include in token scope**, and adds an **Audience** mapper on the **Mappers** tab whose **Included Custom Audience** is the MCP server's URL. The object configured this way, once for each server scope, is a Keycloak client scope.